**Setup steps for the Makers Station Cardputer projects from Code w/ Claude 2026?**

There are four steps to get the pre-made projects running. First, download the project files from the GitHub repo. Second, connect the M5Stack Cardputer to your laptop using the USB-C cable. Third, open Claude Code and point it at the folder you downloaded. Fourth, follow the prompts that appear on screen to flash the projects onto the Cardputer, which loads them onto the device. If any step needs more explanation, the full README in the same GitHub repo walks through the process in detail.